`agent_id` identifies the owning agent on an agent-owned remote session returned by the Compliance API to Claude Enterprise organizations. Its value has the prefix `cagt_`, and `user` is `null` on such a session. A Claude Tag session started by a Slack mention is one example. The companion field `started_by_user` names the human who started the session, but only when one is recorded, so a Claude Tag session can have `null` there.